# Worked example: predicting the result of a rewind in TypeScript

A developer runs a Claude Agent SDK (TypeScript) session with `enableFileCheckpointing: true`, which tracks file changes so that `rewindFiles()` can restore them. During one turn the agent does four things:

1. It changes `utils.ts` with the Edit tool.
2. It runs `sed -i` on `utils.ts` through Bash.
3. It runs `sed -i` on `index.ts`, a file it never touched with Write or Edit.
4. It creates a directory named `helpers`.

**First attempt.** The developer had stored the UUID of the last user message in the stream and gets "No file checkpoint found for this message". That message carried a tool result, and such messages aren't checkpoints. The error means no checkpoint data exists for the UUID; it also commonly follows from an original session without checkpointing enabled, or from resuming before the session completed properly.

**Second attempt.** With checkpointing confirmed on the original session, the developer keeps the first user message UUID as `checkpointId`, lets the session finish, stores its ID as `sessionId`, then resumes with an empty prompt and rewinds once:

```typescript
const rewindQuery = query({
  prompt: "",
  options: { enableFileCheckpointing: true, resume: sessionId }
});

for await (const msg of rewindQuery) {
  await rewindQuery.rewindFiles(checkpointId);
  break;
}
```

**Outcome.** `utils.ts` returns to its checkpoint content, including reversal of the `sed -i` change, because the main conversation had already edited it. `index.ts` keeps its change, as Bash changes elsewhere aren't undone. The `helpers` directory remains, because rewinding restores file content only and doesn't reverse creating, moving, or deleting directories.